A student who asks a tutoring app "How do I solve 5x + 2 = 3 for x?" should not get the direct answer right away or be told to just use a calculator. The better response starts with hints, patiently goes through the problem one step at a time, and offers solutions to similar problems as examples. A developer building this math tutor chatbot on the Claude API shapes Claude's behavior toward those goals with a system prompt, a plain string of guidance on how to respond.